**Which Claude models support Agent Skills?**

*We mix models: `claude-haiku-4-5-20251001` for some jobs and `claude-opus-5-6` for others. Do I have to route Skill requests to the bigger one?*

No routing is needed for availability. Agent Skills, the packages of instructions, metadata and optional resources that Claude uses when relevant, are available on every Claude model. Both `claude-haiku-4-5-20251001` and `claude-opus-5-6` are supported, as are models such as `claude-sonnet-5-6` and `claude-fable-5-2`. The thing to check is your platform. The Claude API, Claude Platform on AWS and Claude Models on Google Cloud (Anthropic managed) offer Skills for all models, while Microsoft Foundry offers them for all models only on Hosted on Anthropic deployments.